**State parameters in the MCP authorization code flow**

State parameters give a Model Context Protocol (MCP) client an original value against which to check the results of the OAuth authorization code flow. The 2026-07-28 MCP authorization specification says clients SHOULD use them and verify them. A client SHOULD discard a result in two cases: when the result does not include the state, and when it mismatches the original state. This is a recommendation at the SHOULD level, listed among the defenses against open redirection.